Seeing `ERR_FILE_NOT_FOUND` or "File not found" in place of the Claude Managed Agents session viewer can mean the browser cannot reach your system's temporary directory. The one-time URL has not been used up by that error: paste it from the terminal into the address bar before 2 minutes have passed since it was printed. The cause is the redirect file that the latest `ant` CLI version uses to launch the viewer for `ant beta:sessions connect --web`.